**Q: What does Zoom Rivet actually do for me? Is it just a REST client?**

It covers more than REST calls. The rivet-sdk skill in the partner-built Zoom plugin, published in the anthropics/knowledge-work-plugins repository, describes Rivet as wrapping three concerns into one module client. The first is auth and token orchestration. The second is a webhook receiver together with event dispatch, so incoming Zoom events reach your handlers. The third is a set of typed wrappers around the REST API endpoints. A module client, such as `TeamChatClient`, therefore handles tokens, receives events and makes API calls as a single object, and the REST wrappers are only one of those three parts.